**Reviewing a developer's habits in Claude in Chrome**

A developer on a paid Claude plan uses Claude in Chrome, the browser extension that lets Claude read, click, and navigate websites. A colleague watched three habits and commented on each.

**Habit 1: copying errors by hand.** The developer opened the console, copied a red error message, and pasted it into the side panel.

*Comment:* The copying is unnecessary. Claude in Chrome reads browser console output itself, including errors, network requests, and DOM state. A request such as "Look at the console and find out why the Save button fails" lets the developer identify and debug the problem without leaving the browser.

**Habit 2: spelling out every click.** To book a follow-up in Google Calendar, the developer wrote a long list of which buttons to press and which fields to fill.

*Comment:* "Schedule a meeting" works as a command there. Claude has built-in knowledge of how to navigate popular platforms, among them Google Calendar, Slack, Gmail, Google Docs, and GitHub, so simple instructions need no detailed steps. In Google Docs, "update the doc" works the same way.

**Habit 3: stalling at an empty prompt.** On an unfamiliar site, the developer wasn't sure what to ask and closed the panel.

*Comment:* Contextual suggestions cover this case. Claude in Chrome offers prompt suggestions and helpful tips based on the website being visited, so a starting point is always available.